**Memo template: caveats to state before hillclimbing a Claude API application**

Hillclimbing means changing a prompt, model or configuration in rounds and keeping the changes that improve an eval result. Before the first round on an application built with the Claude API, write a short memo with four entries so that readers know what the numbers can support.

1. **Resemblance to real traffic.** Put a handful of eval cases next to production requests and record what differs. Any obvious divergence belongs at the front of the memo, where it lets readers calibrate how far the results will transfer.

2. **Interaction shape.** State whether the eval is single-turn, multi-turn or agentic, and state the same for production. The two should match. Effects that arise only in long conversations or agent runs are invisible to a single-turn eval, and a multi-turn or agentic eval likewise fails to capture single-turn effects.

3. **Headroom.** Record the baseline score. At roughly 95% or above, the eval can no longer tell top systems apart, and the rounds will mostly shift cost or latency. That may be exactly what the team wants, provided it is announced before the work starts.

4. **Label balance, for classification-style evals.** Give the label distribution and the majority-class baseline, the score of a predictor that always picks the commonest label. A few lines of Python compute it from the list of gold labels:

```python
from collections import Counter

def majority_baseline(labels):
    counts = Counter(labels)
    return counts, max(counts.values()) / len(labels)
```

Report that baseline beside the model scores in every results table, since a skewed label set gives a high score to a predictor that does no work.